A hardware startup blocks secret project codenames from leaving through Claude's actions. The rule checks one argument of one named tool. It fires for staff using one Claude product and stays silent for staff using another.

The rule runs on an AI security server for Inference hooks (Claude Enterprise organizations only), which allows or denies tool call frames, the requests that list Claude's tool calls. The protocol defines the fields, but not the values a given tool arrives with. A tool's `tool_name`, `input` fields, and `tool_info` values (who runs or provides it) can differ between Claude products and between conversations, and they can change over time.

Three practices fix this. The server should scan all of `input` for the codenames, which works however the tool is labeled. It needs a chosen verdict for calls matching no rule, since unseen names will arrive. The team should also log received `tool_name` and `tool_info` values and review them regularly.